**I tried passing `effort` as a top-level field on a Claude API request because I want cheaper runs. Is that the right place, and is it even the right parameter?**

It is the right parameter in the wrong place. Effort is nested inside `output_config`:

```
output_config: {effort: "medium"}
```

Effort adjusts the tradeoff between how thorough Claude is and how efficiently it uses tokens. Lower values favor token efficiency, and higher values favor thoroughness. Since your goal is cheaper runs, try moving it down, knowing that you give up some thoroughness in exchange. `medium` is often a favorable balance, and `max` is for work where correctness matters more than cost. Verify that the model you use supports effort.